Tenants receive maintenance notices written by Claude, and the property manager's developer keeps editing them by hand. His prompt reads "Write a notice about the water shut-off." He expected a fixed length and a tip about filling containers, but he never asked for either.

A general principle for prompting current Claude models is to be clear and direct. The prompt states the wanted output, including format and constraints. Anything beyond what the task strictly requires is requested explicitly, rather than left for Claude to infer from a vague prompt.

```text
Write a notice about Tuesday's water shut-off, 9:00 to 13:00.
Use a one-line heading and at most four sentences of plain text.
In addition, add a final line advising tenants to fill containers beforehand.
```

The second line sets format and constraints, and the third asks outright for the extra.